Ten copies of the same mid-conversation request, fired in a loop and timed: this is how a developer of a chess-coaching app usually tests a speed change on the Claude API. It fails for the latest one, which uploads only new messages on follow-up turns.

A message thread lets each call after a conversation's first, a continue, send just its new messages, and each continue needs the ID of the last response. A standalone request has no such predecessor, so a thread is timed over whole conversations, either on the eval or in the application's own timing, with prompt caching on in both versions.

One check comes first. An organization's settings aren't visible from a coding session, so the developer looks at the bytes of a conversation's second request to confirm that the API accepted `thread`. Without that confirmation, the timing may not reflect a thread at all.